A Claude Code mod, a plugin of JavaScript or TypeScript event handlers, runs inside Claude Code. Settings hooks (shell commands, HTTP requests, or prompts configured in a settings file), skills, status lines, and MCP servers work from outside it: each runs a script or gives Claude text or tools. Running inside lets a mod do things the others can't. Before writing one, compare it with a settings hook, a skill, or an MCP server if any of those already does what you need.